The eval results are in for a telecom billing chatbot: the leaner Claude API configuration held its pass rate at lower cost per task. The product lead asks whether to flip it on Monday and retire the test suite.

Keep-or-revert decisions are made locally on eval evidence, but three steps surround the switch. Before cutover, the winning configuration is shadow-run on live traffic. That roughly doubles production spend while it runs, so it needs its own approval, separate from the eval budget. After cutover, the eval keeps running. Also after cutover, the savings are confirmed in the usage and cost reports.

That last confirmation works only where the traffic is attributable. If the chatbot shares an API key with the company's other services, the reports may be unable to isolate its spend.